**When Encryption key is hidden for a workspace in the Claude Console**

An administrator selects a workspace on the Data retention page to attach a customer-managed encryption key (CMEK), but **Encryption key** isn't shown. In some Claude Platform organizations, the setting becomes visible only with **Standard data retention** selected, and clicking **Save** is followed by data retention terms that require clicking **Accept**. The organizations that follow this path are those with legacy zero data retention, abbreviated Legacy ZDR.